**What's a safe way to pull just the PDF citations out of a Claude response in Python?**

Loop over the content blocks and test each one before touching its citations, since the Claude API attaches citations only to some blocks. Then keep the citations whose type is `page_location`, the format used for PDF documents. Here `response` is the result of a `client.messages.create` call in the Anthropic Python SDK with citations enabled on the PDF:

```python
pdf_citations = []
for content in response.content:
    if hasattr(content, "citations") and content.citations:
        for citation in content.citations:
            if citation.type == "page_location":
                pdf_citations.append(citation)
```

The `hasattr` check skips blocks without the attribute, and the second condition skips blocks where it is empty. The type check leaves out other formats, such as the `char_location` citations that plain text documents produce.